**Why every new message ends in `error_max_budget_usd`**

If each further message in a Claude Agent SDK conversation comes back with the same budget result, the session has used up a spend cap that is totaled across all its messages. Sending `/clear` resets that budget. The turn cap does not linger this way, because after an `error_max_turns` result the session remains alive and the turn count begins again. These are the rules for streaming input, where several user messages feed one session, and the options involved are `maxBudgetUsd` and `maxTurns` in TypeScript, or `max_budget_usd` and `max_turns` in Python.